Dana has just become the first legal operations hire at a growing manufacturer. She knows that community-built skills exist for legal work, but she has no idea which ones suit a small team that is new to these tools.

The Legal Builder Hub plugin in Anthropic's `claude-for-legal` repository addresses this on first run. Its setup interview doubles as the starter pack recommender, so she does not need a separate step to get suggestions. She runs:

```
/legal-builder-hub:cold-start-interview
```

The interview asks about four things: her practice type, her industry, her team size and her tooling comfort. From her answers it recommends a starter pack, meaning a set of community skills that match that profile. Dana chooses among the recommendations, and the plugin installs the ones she picks.